Which Claude rate limits can you change yourself? For the organization as a whole, the Rate Limits API offers no update, so higher limits have to be requested. For a workspace, you have a choice. By hand, open the Rate limits page in the Claude Console, pick the workspace in the **Workspace** dropdown menu, and click **Edit** beside a model. From code, call the Rate Limits API's Set Workspace Rate Limits endpoint. Setting workspace rate limits isn't available on Claude Platform on AWS.